**Where will the upgraded customers' traffic run?**

A meeting-transcription startup is about to email its earliest customers and ask them to reconnect so that each gets personal credentials. A reviewer asks which part of the startup's Claude organization those customers' requests will land in, and nobody has chosen one.

That choice comes before the email. In Linked billing, a beta feature of Claude Platform OAuth that lets customers pay for Claude usage through their own Claude organization, requests made with a customer's own access token run in the OAuth app's default workspace. Customers on the deprecated scope `org:billing_attribution` have no such token today, and the app must have a default workspace before they approve again.

The order is therefore: turn on `billing:attribution` and **Offline access** on the **Permissions** tab in the Claude Console, make sure that the default workspace is set, and then request approval for `billing:attribution offline_access`.